# Self-test: overriding what Claude Code decides for you

Claude Code makes some choices on its own, including which system prompt to use and whether fast mode is available. Try each scenario before reading the answer.

**1. You run Sonnet 5 with `CLAUDE_CODE_SIMPLE_SYSTEM_PROMPT` unset. Which prompt is the default?**
The full one. Haiku 4.5, Sonnet 5, Opus 4.7, and earlier models in those families default to the full system prompt. Newer models default to the shorter prompt, which has abbreviated tool descriptions.

**2. You want the shorter prompt on Haiku 4.5. Will you lose hooks or CLAUDE.md discovery?**
No. Set `CLAUDE_CODE_SIMPLE_SYSTEM_PROMPT=1`, which works on any model. Both prompts retain the full tool set, hooks, MCP servers, and CLAUDE.md discovery.

**3. A server configuration would select the shorter prompt. Can you insist on the full one?**
Yes. Give the variable any of `0`, `false`, `no`, or `off`. The full prompt is then used on any model, even against an experiment or server configuration.

**4. Your network blocks direct requests to `api.anthropic.com`, so the fast mode availability check fails. Which variable applies?**
`CLAUDE_CODE_SKIP_FAST_MODE_NETWORK_ERRORS=1`, which makes Claude Code read a failed check as available.

**5. With that variable set, the check returns "disabled by your organization". What happens?**
Claude Code honors the response. The variable changes how failed checks are treated and doesn't override that answer.

**6. Your proxy doesn't refuse the check's request but intercepts it. Which variable applies now?**
`CLAUDE_CODE_SKIP_FAST_MODE_ORG_CHECK=1`. It is meant for intercepting proxies, and it skips the client-side check.

```bash
export CLAUDE_CODE_SKIP_FAST_MODE_ORG_CHECK=1
claude
```